# Decision guide: reuse a workspace or create a new one for EFS?

A platform offering Enterprise Frontier Safeguards (EFS) to its customers can turn EFS on in a workspace it already has or create a workspace with EFS on. Ask these questions in order.

**Is the workspace linked to one customer?** Follow the separate rules for linked workspaces.

**Is it on Legacy zero data retention (Legacy ZDR)?** EFS can't be turned on there. Create a new workspace.

**Is it the Default Workspace?** The steps for enabling EFS in an existing workspace don't cover it.

**Does it already carry traffic?** Reuse is possible, with two costs.

The first is preparation. Its customers need approved user profiles, their requests need to include those IDs, and all other traffic has to move out beforehand, since Anthropic can refuse requests without an approved ID once EFS is on.

The second concerns Access Transparency, the Compliance API record of Anthropic personnel accessing your data, which turning on EFS activates permanently for that workspace. On Claude Platform, Claude Platform on AWS, and Claude Models on Google Cloud (Anthropic managed), requests sent soon after that moment in a workspace with existing traffic can remain uncovered for as long as they're kept. Moving the traffic to a new workspace avoids this lasting gap.

**What a new workspace doesn't remove.** Created with EFS on, it has Access Transparency active ahead of its first request. Recording may nonetheless begin up to 2 hours later, and access in those hours might leave no record.